**Lecture notes: three comparisons from one large-input benchmark**

Anthropic's internal defect-search benchmark tests work that is larger than one context window. The recommended handling is to cut such work into parts and give each part one session or one subagent. "Effort" below means the `low`, `medium` or `high` level set for a model.

*1. Cheaper workers.* An orchestrator is a model that dispatches parts to subagents. Claude Opus 5.5 directing Claude Sonnet 5.5 subagents scored about the same as one Claude Opus 5.5 session per part at its default effort, and it cost about a third less.

*2. A stronger model, in two roles.* Placed in the orchestrator seat instead of Claude Opus 5.5, Claude Fable 5.2 cost 19% more and scored about the same. Doing the work alone, from `low` to `high`, it scored 3.2 to 7.5 points above its result with Claude Sonnet 5.5 subagents, at 2.2 to 3.4 times the cost. Against Claude Opus 5.5 alone at `high`, its lead was 1.6 to 5.9 points, at 1.5 to 2.4 times the cost.

*3. A newer version.* Claude Fable 5.2 alone against Claude Fable 5.1 alone:

| Effort | Score gain | Cost |
| --- | --- | --- |
| `low` | 3.6 points | 32% less |
| `medium` | 3.8 points | 37% less |
| `high` | 6.1 points | 21% less |

*Limits.* The costs reflect list prices when the measurements were taken, and they drift as models and prices change. Your escalation rate, how cleanly your tasks split, and your transcript length also move them. Whichever configuration wins on your own tasks should run in shadow on a slice of traffic before cutover, and the evaluation suite should keep running afterward.